A mobile engineer at a fitness studio finds that members can no longer join live classes through the app's embedded Zoom screen. He suspects the video itself, but he can't tell what to rule out first.

The debug-zoom-integration skill in the partner-built Zoom plugin (repository anthropics/knowledge-work-plugins) gives Claude a triage order, a sequence of five layers to work through when a Zoom integration fails:

1. Auth and app configuration
2. Request construction or event verification
3. SDK initialization or platform mismatch
4. Media/session behavior
5. MCP transport and capability assumptions

The engineer's suspect, media behavior, comes fourth. Authentication and app settings are first, the way requests are built or events are verified is second, and SDK startup or a mismatch with his platform is third. Assumptions about MCP transport and capabilities come last. The order serves the skill's aim of isolating the failing layer before a fix is proposed.